Which status reports that an organization lacks a model or a beta feature on the Claude API? For a beta that is not enabled, the answer is 400, with this message:

```
Unexpected value(s) `<value>` for the `anthropic-beta` header.
```

For an unavailable model, the normal answer is 404. A developer might expect `permission_error` (HTTP 403) in each case, but the types returned are `invalid_request_error` and, normally, `not_found_error`.